**Q: I wanted to try the customer feedback synthesis workflow in Claude Cowork, but our admin controls plugins and I can't see the Product Management one. I guess I'm stuck until they enable it?**

No, you can go ahead now. The Product Management plugin is optional for this workflow. It provides the `/synthesize-research` skill as a starting point, already structured to cluster raw feedback into themes and rank them. If your admin manages plugins and it isn't available yet, skip that setup step. A plain prompt that asks Claude to cluster your feedback into themes and write a Voice of Customer brief works without the plugin.